Claude API usage tiers cannot be raised by paying. No deposit moves a customer up to a higher tier, and no purchase does either, since tiers are assigned automatically. A customer who needs higher rate limits has a different route: they can submit a request in the Claude Console after their usage reaches at least 50% of the limits they currently have.